OracleDB is a plugin listed in the Claude marketplace, on the page claude.com/marketplace/plugins/oracledb. Its listing describes what it does in one line: "Connect, query, and interact with Oracle Databases and their data." That covers three activities, namely establishing a connection to an Oracle Database, running queries against it, and working with the data it holds. The plugin carries the "Anthropic verified" label on its marketplace page.